The Express webhook handler example in the Zoom plugin's subscriptions reference (Anthropic's knowledge-work-plugins repository) takes its secret from the `ZOOM_WEBHOOK_SECRET` environment variable. When `verifyWebhookSignature`, the example's signature check, fails, the handler returns 401 "Unauthorized". Otherwise it switches on the body's `event` field and responds 200 "OK". An abridged version keeping one case:

```javascript
app.post('/zoom/webhook', (req, res) => {
  const WEBHOOK_SECRET = process.env.ZOOM_WEBHOOK_SECRET;
  if (!verifyWebhookSignature(req, WEBHOOK_SECRET)) {
    return res.status(401).send('Unauthorized');
  }
  const { event, payload } = req.body;
  switch (event) {
    case 'meeting.started':
      console.log(`Meeting started: ${payload.object.topic}`);
      break;
  }
  res.status(200).send('OK');
});
```